**Q: What is Claude for Life Science Teams, in a sentence or two?**

Claude for Life Science Teams is Anthropic's solution offering for life sciences, presented on claude.com under the tagline "Chase the science that was out of reach." Anthropic describes Claude as a collaborator that works through problems alongside a team and provides full citations and audit trails as it does so. The span of work that Anthropic names runs from a team's first hypothesis to the final submission. In Anthropic's own wording, "Claude works through problems alongside your team with full citations and audit trails, from your first hypothesis to the final submission."